**Q: Somebody copied our material and posted it on a hosting site. I'm new to the claude-for-legal IP plugin and have just started an infringement triage. Will it point me toward a takedown notice, or do I have to know to ask?**

It can point you there. The infringement-triage skill in Anthropic's ip-legal plugin tells Claude to offer a DMCA takedown when the triage points toward an assertion, your practice profile's posture supports asserting, the mode is copyright, and the accused material is hosted content. The offer reads:

> Want me to prepare a DMCA takedown? Run `/ip-legal:takedown`.

This is only an offer. The takedown itself comes from `/ip-legal:takedown`, a separate skill gated by the approval chain in your practice profile.